**How to obtain and cache a Zoom S2S OAuth token**

These steps follow the guide "Backend Automation with Server-to-Server OAuth" in the partner-built Zoom plugin for Claude (repository anthropics/knowledge-work-plugins). Server-to-Server (S2S) OAuth authenticates one machine to another.

1. Configure an app in the Zoom Marketplace with the app type Server-to-Server OAuth.
2. Add the scopes `meeting:write:admin`, `user:write:admin` and `report:read:admin`.
3. Collect the Account ID, Client ID and Client Secret.
4. Write a function that looks in Redis first and contacts Zoom only when nothing is cached.

```javascript
async function getZoomToken() {
  let token = await client.get('zoom_s2s_token');

  if (!token) {
    const response = await axios.post(
      'https://zoom.us/oauth/token',
      'grant_type=account_credentials&account_id=' + ACCOUNT_ID,
      {
        headers: {
          'Authorization': 'Basic ' + Buffer.from(`${CLIENT_ID}:${CLIENT_SECRET}`).toString('base64')
        }
      }
    );

    token = response.data.access_token;
    await client.setex('zoom_s2s_token', response.data.expires_in - 10, token);
  }

  return token;
}
```

Here `client` is a Redis client made with `redis.createClient()`. The Account ID travels in the POST body, while the Client ID and Client Secret are joined by a colon, base64-encoded and sent in a Basic `Authorization` header. Zoom's response supplies `access_token` and `expires_in`. Setting the time to live (TTL) to `expires_in - 10` makes the cached copy lapse 10 seconds before the token does.

5. Test the function. The guide's first test checks that the token has three segments separated by dots. Its second calls `getZoomToken()` and then confirms that Redis holds a value under `zoom_s2s_token`.